**Decision guide: should this Messages API request use web search?**

Four questions settle whether to add Claude's web search tool to a Messages API request, and how to set it up.

**1. Does the answer depend on facts Claude may not have?**
Without a tool, Claude draws on its training. It doesn't know things that are newer than that training or that were never included in it. If the question needs such facts, either you look them up yourself, or you add the web search tool so that Claude searches during the request and bases its answer on the results.

**2. Does your platform offer it?**
Web search is not offered on every cloud platform. Confirm that yours has it before you design a feature around it.

**3. Have you allowed for the extra charge?**
Token charges are only part of the bill. Every search is billed in addition to what you pay for tokens.

**4. Can you accept any site as a source?**
If the request sets no restriction, nothing limits where Claude searches, and the open web includes forum posts and reseller sites. When the answer has to rest on sites you trust, such as official publishers or governments, add the `allowed_domains` field to the tool's entry in the `tools` list. Search results are then limited to the sites you name.

```json
{
  "type": "web_search_20260209",
  "name": "web_search",
  "allowed_domains": ["ontario.ca", "canada.ca"]
}
```

Leave `allowed_domains` out when the whole web is an acceptable source, and include it when only particular sites are.